**Why a linked file outside the project may not attach**

Suppose a project contains a symlink to a file stored elsewhere on disk, and mentioning it in Claude Code attaches nothing. This matches a change made on December 21, 2026, in version 2.1.354, when some symlinks leading out of the project stopped being included by @-mentions. To get the file attached, allow reading its real destination: the fix is a `Read` allow rule for the target file at the end of the link.